`claude_code_runner_pool_deleted` records, in the Compliance API feed at `GET /v1/compliance/activities`, that a self-hosted Claude Code runner pool was deleted. The `runner_pool_id` string identifies the deleted pool, for example "ccpool_01HX...". The `display_name` field is optional and may be null; when present, it holds the pool's display name at deletion time.